Priyanka supports a mixed fleet of Windows, macOS, and Linux machines. She chose a particular SSH program for everyone in the Enterprise Admin Console, yet a connection made just after Claude Desktop started went through a different one.

Two Claude Desktop keys pin the client: `sshTransport` and `sshClientPath`. After a device moves from a managed profile or registry policy to a console organization, both take the console's values, or the default for a key that the console leaves unset. Values from the profile or its bootstrap server no longer apply.

The startup behavior is expected. At a launch, until the app downloads the console's configuration, no client is pinned: Windows devices use the built-in SSH client, and macOS and Linux devices use their OpenSSH client, whatever the console sets. Priyanka sets both keys in the console if she relies on them, and they take effect once the download has happened.